The OS identity broker, the operating system's built-in Microsoft sign-in component on Windows and macOS, avoids two obstacles when Claude Desktop on 3P signs in to Microsoft Entra ID. It removes the need for a `localhost` or `127.0.0.1` loopback redirect on the device, which some network policies block. It is also unaffected by Conditional Access policies that block the device-code authentication flow.